**Q: I'm new here and keep seeing "skills" mentioned alongside Claude. My guess is that I explain my process one time and Claude keeps following it. Is that roughly the idea?**

Your guess matches Anthropic's description. In announcing "A complete guide to building skills for Claude" on January 29, 2026, Anthropic wrote: "Skills let you teach Claude your workflows once and apply them consistently." The two key words are "once" and "consistently." The teaching happens a single time, and the workflow is then applied in a consistent way. Document creation and research processes are two examples Anthropic gave of repeatable tasks that power users have been interested in automating with skills.